The Whatagraph connector is one of the components included in Whatagraph Marketing, a plugin for Claude listed in the Claude marketplace. It connects to mcp.whatagraph.com. The connector appears under "What's included" on the plugin's listing, with the name Whatagraph, ahead of items such as account-changes, budget-pacing and daily-check. The plugin as a whole supplies marketing playbooks that work on a user's Whatagraph data.